**Citations and renamed union variants in the Java SDK**

Citations first became available to Java users of the Claude API on January 29, 2025. Upgrading to get them meant accepting a breaking change, because the method and variable names for union variants were revised at the same time. The client gained `close`, `_headers` and `_queryParams` methods as well. These changes made up release 0.1.0-alpha.10 of the Anthropic Java SDK (anthropic-sdk-java).